**Text editor tool `name` by version**

The `name` of the text editor tool in the Claude API's beta Messages API depends on the tool's version. `text_editor_20250124` uses `"str_replace_editor"`. Both `text_editor_20250429` and `text_editor_20250728` use `"str_replace_based_edit_tool"`. A definition therefore pairs each `type` with the name that belongs to it, as these three objects show:

```json
[
  { "type": "text_editor_20250124", "name": "str_replace_editor" },
  { "type": "text_editor_20250429", "name": "str_replace_based_edit_tool" },
  { "type": "text_editor_20250728", "name": "str_replace_based_edit_tool" }
]
```